**Our MCP team has its own hosting setup that works fine. Now that there's an Infrastructure Working Group, will we be forced to migrate to whatever they standardize on?**

You won't. The charter of the Model Context Protocol (MCP) Infrastructure Working Group says infrastructure that works well should stay where it is, and that the group should begin with gaps and with manual work that keeps being repeated. Taking over a service or requiring a migration without its owners' agreement is out of scope. A change to another team's infrastructure needs agreement with the responsible owners, and the charter says the same about changing an existing setup or who owns it.